An escape room design assistant emails the finished riddle to the owner and writes Claude Opus 5.6's working-out to a separate notes file. The developer assumed fixed positions, reasoning first and answer second, and wants something sturdier than counting items in the reply.

When Claude thinks, `$message->content` in the Anthropic PHP SDK holds one or more thinking blocks ahead of the `TextBlock`. The answer's position is therefore not fixed, and the code loops over the blocks and checks each type before reading it:

```php
use Anthropic\Messages\ThinkingBlock;

foreach ($message->content as $block) {
    if ($block instanceof ThinkingBlock) {
        $notes .= $block->thinking;
    } elseif ($block->type === 'text') {
        $riddle .= $block->text;
    }
}
```

`$block->type === 'thinking'` also works as the check, while `instanceof` narrows the type for the PHPStan analyzer. On Opus 5.6 the notes stay empty unless the request's `thinking:` array includes `'display' => 'summarized'`.